**The work between prompt and result: a short lesson on agent harnesses**

A model that works through a large task needs software around it. Something has to call the model again after each step, execute the tools it asks for, and provide a place for its commands to run. That surrounding software is called a harness, and the repeated cycle of model call and tool execution is the agent loop.

On Claude Platform, the harness can come from one of two places. A developer using the Messages API writes it. The Messages API gives direct prompting access to the model, which suits custom loops and fine-grained control over each step. A developer using Claude Managed Agents, currently in beta, configures a harness that Anthropic has already built and that runs on managed infrastructure.

Inside that managed environment Claude operates as an autonomous agent. It can securely:

- read files
- run commands
- run code
- browse the web

The harness also handles efficiency work that a custom loop would otherwise have to address. Prompt caching and compaction are built in, along with other performance optimizations aimed at efficient, high-quality output.

Taking the pre-built route removes four construction jobs: the agent loop, the tool execution layer, the sandbox and the runtime. This makes Managed Agents a match for workloads that call for minimal infrastructure.

Duration is the other signal. Managed Agents is best for long-running and asynchronous work, where a task takes minutes or hours and many tool calls. Tracing a bug through a large repository by reading files, running tests and revising a fix is a task of that shape. When the priority is shaping every turn of the loop by hand, the Messages API is the better fit.